**Q: There's a notice above the message box saying "Can't reach" and then my laptop's name, and Claude Science won't run my analysis there. What does it want from me?**

That notice appears when Claude Science (beta) can't run code on your own computer because it can't reach the computer. Check three things on the machine named in the notice:

- It's awake.
- It's online.
- The Claude desktop app is open on it.

A VPN or a firewall can also block the connection, so look at those if the first three checks pass. Once you've dealt with the cause, select **Try again** to retry the connection.